**Q: I thought only `claude doctor` could report problems fetching Claude Code's server-managed settings. Is there nothing inside a running session?**

There is. `/status` shows the same `Managed settings (remote)` line in a running Claude Code session, though only in certain cases. It appears after a failed fetch of server-managed settings, the organization configuration that Claude Code downloads from Anthropic's servers. It also appears for some causes of a skipped fetch, such as a third-party provider variable or a custom `ANTHROPIC_BASE_URL` exported in the user's shell.

Because `/status` covers only some skip causes, `claude doctor` on Claude Code v2.1.248 or later remains the fuller check of the fetch outcome on a machine.